**Every SPIRE example uses `k8s:ns` and `k8s:sa`. My Claude API batch process runs as UID 1000 on a bare host. What's the equivalent?**

Use a host-level selector. A selector is the runtime attribute that a SPIRE registration entry maps to a SPIFFE ID, and workloads outside Kubernetes use host-level ones. For your process, pass `-selector unix:uid:1000` when you create the entry for Workload Identity Federation with Anthropic. A `unix:path` selector also exists, with one precondition. The SPIRE Agent's unix workload attestor configuration must contain this setting:

```text
discover_workload_path = true
```

Without it, path-based selection does not work.